`/apollo:enrich-lead` is the command that runs the enrich-lead skill of the Apollo plugin for Claude Code and Cowork. The skill is marked user-invocable, and the command is followed by an identifier for the lead. Its front matter declares:

```yaml
user-invocable: true
argument-hint: "[name, company, LinkedIn URL, or email]"
```

The skill's examples show five input forms: a name at a company, a LinkedIn profile URL, an email address, a name with title and company, and a title and company alone, such as "CEO of Figma".